If Bundles are cleaned while a pipeline's list still names the plugin, the pipeline can add it right back for Claude in Slack. So edit the pipeline's lists first. Then list the Bundles, note which ones contain the plugin by reading each, and remove it from those, knowing that an active session might not let go of it. These are the opening steps for stopping a plugin on Claude Tag Bundles with the beta, Enterprise-only Claude Tag API.